**Three refactoring chores, zero archived resources**

*With the Anthropic Terraform provider I have to rename a workspace's address, drop another workspace from management, and guard a third against bad plans. What do I use for each?*

A `moved` block changes an address. It can't change the resource's type.

```hcl
moved {
  from = anthropic_workspace.research
  to   = anthropic_workspace.lab
}
```

A `removed` block with `destroy = false` stops managing a resource without archiving it.

```hcl
removed {
  from = anthropic_workspace.legacy
  lifecycle {
    destroy = false
  }
}
```

For the third workspace, add `lifecycle { prevent_destroy = true }` to its resource block. That setting belongs on anything that a mistaken plan must never archive.